# Troubleshooting: wrong ID passed to `Workspaces.Remove` in the Anthropic Go SDK

**Situation.** Code written with the Anthropic Go SDK (anthropic-sdk-go) adds a workspace to a federation rule or a service account, then tries to undo that by reusing the same ID:

```go
_, err = client.Organization.ServiceAccounts.Workspaces.Add(ctx, serviceAccountID, addParams)
_, err = client.Organization.ServiceAccounts.Workspaces.Remove(ctx, serviceAccountID, removeParams) // wrong ID
```

Both IDs are plain Go strings, so the second line compiles.

**Cause.** On both `Workspaces` services, `List` and `Add` take the parent's ID as their string argument, while `Remove` takes the workspace ID.

For service accounts, `List` (GET, with `anthropic.OrganizationServiceAccountWorkspaceListParams`) and `Add` (POST, with `anthropic.OrganizationServiceAccountWorkspaceAddParams`) use /v1/organizations/service_accounts/{service_account_id}/workspaces. `Remove` sends DELETE /v1/organizations/service_accounts/{service_account_id}/workspaces/{workspace_id}.

Federation rules follow the same layout under `client.Organization.Federation.Rules.Workspaces`. `List` (GET, with `anthropic.OrganizationFederationRuleWorkspaceListParams`) and `Add` (POST, with `anthropic.OrganizationFederationRuleWorkspaceAddParams`) use /v1/organizations/federation_rules/{federation_rule_id}/workspaces. `Remove` sends DELETE /v1/organizations/federation_rules/{federation_rule_id}/workspaces/{workspace_id}.

**Fix.** Give `Remove` the workspace ID, followed by its params value.

```go
// saRemove is an anthropic.OrganizationServiceAccountWorkspaceRemoveParams
saResp, err := client.Organization.ServiceAccounts.Workspaces.Remove(ctx, workspaceID, saRemove)

// ruleRemove is an anthropic.OrganizationFederationRuleWorkspaceRemoveParams
ruleResp, err := client.Organization.Federation.Rules.Workspaces.Remove(ctx, workspaceID, ruleRemove)
```

Here `saResp` is `*anthropic.OrganizationServiceAccountWorkspaceRemoveResponse` and `ruleResp` is `*anthropic.OrganizationFederationRuleWorkspaceRemoveResponse`. These are not the types that `Add` returns, which are `*anthropic.ServiceAccountWorkspaceMember` for a service account and `*anthropic.FederationRuleWorkspace` for a federation rule.

**Check.** Call `List` with the parent's ID and inspect the result. It is `*pagination.PageCursor[anthropic.ServiceAccountWorkspaceMember]` for a service account and `*pagination.PageCursor[anthropic.FederationRuleWorkspace]` for a rule.